**I get that old reasoning survives a non-Claude turn. What about the thinking that Claude Fable 5.1 produces afterwards, with that foreign turn sitting in its history?**

That thinking stays valid as well. On the Claude API, Claude Fable 5.1 thinking blocks minted after a non-Claude model's turn can be replayed like any others. The conditions are the ones that protect the earlier blocks: the outside turn was appended after the existing history as an ordinary assistant message with `text` and `tool_use` content and no `thinking` blocks, and nothing earlier changed. From then on, the outside turn is part of the conversation before those newer blocks, which preserved thinking's prefix check requires to be unchanged, so leave it as written.